A deployment, which binds an agent to an environment, credentials, initial events and an optional schedule, can show a pause reason other than an error. In the public beta Anthropic Terraform provider, the `anthropic_beta_deployment` resource divides its `paused_reason` attribute into two read-only branches. Details of a failed run go under `paused_reason.error`. The alternative branch, for which the reference page lists no nested fields, is `paused_reason.manual`.